You closed the Claude Console dialog before copying the secret it had just generated, and now your code has nothing to call the Claude API with. The full value was shown only that one time, so create another key. Then copy the new value and save it somewhere safe, such as a secrets manager. This one-time display applies to the Developer API key you create in the Console.